Moving budget toward what converts and pacing spend over the course of a day are among the ongoing optimization tasks claimed in the Claude marketplace listing for Adspirer Retail Media Ads, a retail media agent for Amazon Ads and Walmart Connect. The listing also assigns the agent dayparting, placement multipliers and bids, plus the writing and refreshing of headlines and ad copy. Where a matter requires a human call, the agent flags it.